**Getting oriented with Claude Code**

*Question:* New to Claude Code. Where do I find out what it even is before I try it on a real project?

*Answer:* Look at the "Build with Claude" collection on Claude Academy (academy.claude.com). One part of it is devoted to Claude Code and addresses three things: what the tool is, how it works, and the core workflows people use for real work. That matches your situation, since you want both the explanation and the practical routines. The same collection also covers writing skills that Claude Code follows when a task calls for them, so you have a next topic once the basics are clear.